Months ago, a museum's digital team wrote a parser that turns Claude organization events into rows for its data warehouse, fed by a job that asks for one time range after another. Now the team wants the job to resume from a bookmark instead, and someone has budgeted a week to rewrite the parser.

The rewrite isn't needed. The Compliance API's Activity Feed supports two consumption patterns, and both return identical `Activity` objects:

- **Window polling** runs periodically and bounds each request with `created_at.gte` and `created_at.lt`.
- **Cursor-driven incremental reads** persist a cursor, an opaque position marker, from one response and pass it on the next request. For newer activities, that means saving `first_id` once `has_more` is `false` and sending it as `before_id`.

What differs is the state that the client keeps between calls. The museum's work is a durable place for the cursor and a new fetch loop; the parser stays as written.